Kenji maintains developer tooling at a university lab. He wants a bug in his JavaScript vetting code to keep a student's Claude Code add-on out rather than wave it through.

His vetting code is a policy mod, an organization's plugin whose `plugin.register` hook runs each time another mod (a plugin that runs code inside Claude Code) is about to load. Claude Code skips a hook that throws, so the mod loads unchecked. To fail closed, Kenji moves the check into a named function, `async function checkMod($, e, next)`, and chains a `.catch` handler:

```javascript
on('plugin.register', checkMod).catch(async ($, e, next) => {
  if (e.tier !== 'user') return next(e)
  if (e.provides && !next.called) return next({ ...e, provides: { ...e.provides, modules: [] } })
  return { refuse: 'Acme policy check failed, so this mod was not loaded' }
})
```

A user's mod now doesn't load when `checkMod` throws. `e.provides` requires Claude Code v2.1.326 or later. The handler can't be relied on when the check exceeds its time limit.